**The ∷ mark in Claude Code conversations**

The ∷ mark became the opening symbol for most warnings, errors and notices shown in a Claude Code conversation, starting with version 2.1.337 on December 4, 2026. Its purpose was to make those messages easier to tell apart from Claude's replies. The change covered most such messages, so some warnings, errors or notices may appear without it.